`always_allow` is the default permission policy for the agent toolset and for custom tools in the Claude Managed Agents API (beta), so their calls run without a check. `always_ask` is the default for MCP toolsets, so each call to an MCP server's tool waits for your approval. Amazon Bedrock is an exception: agent and MCP toolsets sent with no policy get `auto` there, or `always_ask` where `auto` isn't available.